The effort descent in an eval-driven cost-reduction search lowers Claude's effort level one step at a time and measures each setting on the app's eval. Its savings saturate stepwise: every step down saves less than the one before, while the variance of results grows. The descent should stop once the measured differences fall inside the noise band, the range within which the eval cannot tell a real change from measurement noise.